Greptile, which builds AI agents that review pull requests, makes heavy use of the Claude Agent SDK's sub-agent capabilities, in which parts of the work are handed to separate agents. According to Anthropic's case study, one sub-agent handles memory retrieval. It pulls from a bank of information containing coding standards the customer's team has expressed, idiosyncrasies Greptile has learned about the codebase, and context from documentation, claude.md files and cursor rules. This accumulated knowledge informs every review.